**Running commands on developers' computers from the Enterprise Admin Console**

An admin who wants Claude Code in the terminal to run commands on developers' machines, with no prompt to the developer beforehand, can set this up centrally. The commands arrive as managed settings and take effect on computers that accept the organization's commands. Developers need version 2.1.336 or newer. Older versions skip the commands but keep using the organization's connection. The settings that do this are `hooks` and `statusLine`, entered in the JSON on the Enterprise Admin Console's **Claude Code** page.